After signing in with the Anthropic CLI, running `ant auth status` displays the organization's UUID, the same one printed on the Claude Console's Organization settings page. Terraform users on the Claude API need this value, because the beta Anthropic provider requires it. Nothing other than the provider block can set it, so declare a Terraform variable, fill it in (for example through `TF_VAR_organization_id`), and reference it in the block:

```hcl
provider "anthropic" {
  organization_id = var.organization_id
}
```

The required argument is `organization_id`.